**Bright Data plugin: scraper builder skill**

The scraper builder is a skill in the Bright Data plugin for Claude Code. It walks the user through a 6-phase workflow whose goal, in the words of the plugin's Claude marketplace listing, is "creating production-ready scrapers". The workflow begins with requirements gathering and site reconnaissance, moves on to selector extraction and pagination handling, and ends with final assembly.